Jamal, a freelancer, has a newly generated assistant for a camera shop that passes its first checks. The client asks when customers can use it, and he needs an honest list of what remains.

The `/scaffold-commerce-agent` command from the commerce-builder plugin ends by printing that list. Jamal commits the scaffold with its decision record and confirms that `requirements.txt` either vendors the packages or pins them at the recorded ref:

```
git+https://github.com/anthropics/commerce-agents@<ref>#subdirectory=<PACKAGE_DIR>
```

Next he wires each stub, the session store, and the checkout handoff that were left as TODOs. He runs `/add-commerce-flow` with `search-discovery` or `performance-insights`, then `/author-commerce-evals` once a flow works. Before exposing the agent, he reads `docs/deployment.md` and `docs/safety.md` in the anthropics/commerce-agents reference.